A Model Context Protocol (MCP) client that wants to learn when the server's tool list changes or a resource is updated has to opt in. Over Streamable HTTP in revision 2026-07-28, it sends a POST containing a notification filter and receives a long-lived Server-Sent Events stream in reply. Messages such as `notifications/resources/updated` or `notifications/tools/list_changed` arrive only if the client chose those types, and progress messages stay on the stream of the request they relate to. The method for that POST is `subscriptions/listen`.